Devraj is writing the bridge between a C# reception-desk app and Zoom's native video library. He wants C# colleagues to use one clean class without seeing any of the library's C++ types.

In the Zoom plugin's UI Integration Guide for Zoom Video SDK Windows (repository anthropics/knowledge-work-plugins), the WinForms wrapper is a C++/CLI managed class declared as `public ref class ZoomSDKManager`. It hides native types by holding them in private `void*` members:

```cpp
// ZoomSDKManager.h (C++/CLI)
public ref class ZoomSDKManager {
private:
    void* m_pVideoSDK;              // Hide native types
    void* m_pSessionHandler;        // Native callback handler
```

`m_pVideoSDK` holds the SDK, and `m_pSessionHandler` holds the native callback handler. The wrapper exists because the Zoom Video SDK is native C++, and with these members kept private and untyped, the C# side works with the class's public events and methods.